**How to detect a streaming refusal with the Messages API in Python**

When a safety classifier stops a Claude response while it streams, the Messages API ends the stream with `stop_reason` set to `"refusal"`. This is a streaming refusal, and it is always on, in Managed Agents as well as the Messages API.

**Step 1.** Stream the response and collect the final message, because the stop reason comes only at the end.

**Step 2.** On a refusal, show a notice and drop the declined turn from the history.

```python
client = anthropic.Anthropic()
messages: list[anthropic.types.MessageParam] = [
    {"role": "user", "content": "How do I prevent buffer overflows in C?"}
]

with client.messages.stream(
    model="claude-opus-5-6",
    max_tokens=1024,
    messages=messages,
) as stream:
    for text in stream.text_stream:
        print(text, end="", flush=True)
    response = stream.get_final_message()

if response.stop_reason == "refusal":
    messages.pop()
    print("\n[This response was stopped. Try rephrasing your message.]")
else:
    messages.append({"role": "assistant", "content": response.content})
```

This Python SDK example uses Claude Opus 5.6 and prints a notice after the partial text. An application with a user interface should replace that text.

**Step 3.** To learn why the response stopped, read `stop_details` from the `message_delta` event. It provides `category` and `explanation`, either of which can be `null`.

**Where this applies.** For the Messages API, streaming refusals are available on all models on the Claude API, Claude Platform on AWS, Amazon Bedrock, Amazon Bedrock (bedrock-runtime), Microsoft Foundry, and Claude Models on Google Cloud in both its Anthropic managed and Google managed forms. Managed Agents support is listed only for the first two, in beta.